In an organization that has enabled HIPAA, members can't have Claude act on their open Chrome pages until someone with the Owner or Primary Owner role enables the extension in **Organization settings**. Other organizations start differently. A Team organization has the extension enabled from the start, and an Enterprise organization has it enabled too, provided it hasn't disabled the extension earlier. The extension that follows these defaults is Claude in Chrome.